An Azure workload that needs to call Claude can prove who it is with a token from Microsoft Entra ID. It first obtains an Entra-issued JSON Web Token, then swaps it at runtime for a short-lived Anthropic access token beginning with `sk-ant-oat01-`, which authenticates its Claude API requests. This mechanism is Workload Identity Federation (WIF), and the swap happens at `POST /v1/oauth/token`.